**`attribution.sessionUrl` setting in Claude Code**

`attribution.sessionUrl` is a Claude Code setting introduced in version 2.1.183 on June 19, 2026. It was added so that the claude.ai session link can be omitted from commits and pull requests (PRs). The setting concerns two kinds of session, web sessions and Remote Control sessions, and the link in question is the one pointing to the session on claude.ai.